`image-build/`, a directory in the self-hosted Claude Managed Agents release archive, contains two scripts that a custom sandbox image must install under new names, make executable, and run before the worker starts.

| In the archive | In the image | Job |
| --- | --- | --- |
| `image-build/with-repositories.sh` | `/usr/local/bin/cma-with-repositories` | Clones one session's repositories |
| `image-build/with-egress.sh` | `/usr/local/bin/cma-with-egress` | Points the session's tools at the egress gateway, if the server runs one |